**Q: Hi! I'm new to all this. My team lead mentioned using Foundry with Anthropic's Python library, but our lockfile has version 0.72.0. Does that one include it, or when did it show up?**

Version 0.72.0 doesn't include it. The Anthropic Python SDK added the Foundry SDK in version 0.74.0, released on 2025-11-18. Your locked version dates from 2025-10-28, three weeks earlier. A bump to 0.73.0 (2025-11-14) would not be enough either, because that release also predates the addition. Update the lockfile to at least 0.74.0, which is the first Python SDK release that shipped with the Foundry SDK.